**Worked example: identical bodies, and a mismatch error**

A developer sends a request to `claude-opus-5-5` on the Claude API with fallback credit, a beta feature enabled by `fallback-credit-2026-07-01`. The request is refused, and the refusal includes a token that can credit the first model's cache reads on a retry. She resends to a fallback model with the token and receives a 400:

```text
fallback_credit_token: request body (including render-shaping fields such as tool_choice/thinking) does not match the original refused request
```

Her first step is to read the prefix. Because the message starts with `fallback_credit_token:`, it is a token error. Without the prefix, she would have been looking at the fallback model's own validation.

The message has two documented causes. One is an added partial response that doesn't match or isn't accepted, which is fixed by resending with the token and no assistant message. She appended nothing, so she turns to the second: a field, a message or a beta differs from the refused request.

The bodies look alike, so she compares the betas. Her retry path builds its own beta list and omits one that the first request sent. A beta present on just one of the two requests can fail the match with the very wording used for a body difference. She restores it so that both requests carry the same betas.

Before resending, she also confirms that her code didn't remove thinking blocks, another thing to check for this symptom. Had she been unable to restore the difference, her remaining option was a retry without the token.